**Internal use, non-promptable offerings and promptable offerings**

The kind of use determines what an organization with an Anthropic account team must do to run Claude Opus 5.6 under its legacy zero data retention (Legacy ZDR) arrangement. For its own internal use, and for non-promptable offerings, the team's confirmation of eligibility is enough and there is nothing more to sign. A promptable offering adds a contractual step that comes first. Unless existing signed terms already cover Claude Opus 5.6, the organization accepts the Platform Zero Data Retention terms.